**Getting flagged requests to re-run on Bedrock, Agent Platform, or Foundry**

For Claude Code to retry a safety-flagged request on a different model through Microsoft Foundry, Amazon Bedrock, or Google Cloud's Agent Platform, it needs an Opus model ID from your deployment. That holds even when the session itself runs Sonnet or Fable. Whichever Opus version you name is the one used when a flagged request falls back to Opus. Supply the ID in the `ANTHROPIC_DEFAULT_OPUS_MODEL` environment variable, then complete the additional step that matches your session's model.